`claude_project_created`, `claude_project_archived`, `claude_project_deleted`, `claude_project_reported` and `claude_project_sharing_updated` are Claude project activity types in the Compliance API feed (`GET /v1/compliance/activities`). The first four mean a project was created, archived, deleted or reported. The last one means the project's sharing settings were updated. Any of them can be supplied in the `activity_types[]` filter.